The steps that turn Claude Tag off by default, which include an owner turning off **Enable Claude Tag in Slack** in claude.ai, reach more than unapproved channels. They also turn Claude off in group direct messages, and they might turn it off in an approved channel that's shared across a Slack Enterprise Grid. One-to-one direct messages aren't covered by these steps.